**My Agent Skill misses some prompts it should catch and fires on others it shouldn't. Which way do I change the description?**

The two kinds of failure point in different directions, so treat them separately.

When should-trigger queries fail, meaning the skill was needed but not invoked, the `description` in `SKILL.md` may be too narrow. Broaden its scope, or add context about when the skill is useful.

When should-not-trigger queries set the skill off, the description may be too broad. Be more specific about what the skill does not do, or clarify where the boundary lies between this skill and adjacent capabilities. A CSV analysis skill that fires on a request to upload CSV rows to a database, for instance, needs that boundary between analysis and database ETL spelled out.